**Q: Can `claude -p --resume` take a session's name?**

Yes. Claude Code 2.1.101 (April 10, 2026) improved `claude -p --resume <name>` to accept session titles. The title can be one that you set in either of two ways: with the `/rename` command, or with the `--name` flag.

For example, if you gave a session the title `auth-refactor`, you can refer to it by that title:

```bash
claude -p --resume auth-refactor
```

Here `auth-refactor` is only a sample, so substitute the title you set through `/rename` or `--name`.